**Headers that carry over between platforms**

Three header lines need no edits when a call that updates an agent is moved from `api.anthropic.com` to Claude Platform on AWS or to Google Cloud (Anthropic managed). The body type stays `Content-Type: application/json`, the API version stays `anthropic-version: 2026-10-21`, and the beta stays `anthropic-beta: managed-agents-2026-04-01`. Hosts and credentials change from one platform to the next, while this trio is shared by all three forms of the Managed Agents Update Agent request.